**Voyage embeddings: unit length and the dot product**

Voyage embeddings, the text vectors produced by Voyage AI's embedding models, are normalized to length 1. Because of this, the cosine similarity between two of them is essentially the same as their dot product. The Claude Cookbooks guide to Voyage AI embeddings therefore calculates similarity in Python with a single NumPy call, where `embd1` and `embd2` are the two embedding vectors:

```python
import numpy as np

similarity = np.dot(embd1, embd2)
# Voyage embeddings are normalized to length 1, therefore cosine similarity
# is the same as dot-product.
```